# Worked example: reviewing three payroll flags

The payroll-prep skill in Anthropic's Small Business plugin gives Claude sample wording for timesheet anomalies, called flags. Suppose one pay period produces three: a missing clock-out, a changed rate and an unknown name.

The skill treats this batched prompt as the wrong approach:

```
3 anomalies found. Review and confirm to proceed.
```

A batched request simply gets a yes. Claude is told to ask separate questions that each name the person, the day and the dollars, take the answers one at a time, and record them. Owners give real answers that way because they are thinking about a single person.

**Flag one.** A shift has a clock-in and no clock-out. Claude is to report the hours as unknown, leave the whole shift out of gross pay, and ask.

```
Marcus, Thursday 3/12: clocked in 6:40 AM, no clock-out.
Hours unknown — his gross below excludes that shift entirely.
What did he actually work?
```

**Flag two.** A pay rate has moved. Raises and data errors are both common, and the skill calls pay corrections "miserable to unwind," so Claude should show both rates and the dollar difference instead of using the new one silently.

```
Luis reads USD 32.00 this period, USD 29.50 last. That is USD 100 a week.
Raise, or a bad entry?
```

**Flag three.** A name has no hire record. Normal-looking hours are no reason to include it, since paying first and sorting it out later creates a tax and classification problem.

```
"D. Amara" appears on the sheet with 22 hours. No hire record.
New apprentice, or a name I should be matching to someone?
```